**"Is everything in our bucket double-encrypted?"**

*Context: I'm documenting a Claude Platform workspace that has both customer-owned storage and a customer-managed key, and I wrote that all stored data sits under both keys.*

That line needs correcting, because coverage depends on the data type. Transcripts and Safety Cases in your bucket are encrypted by the bucket's key alone, the one created along with the bucket and roles. The customer-managed key, which you create in your key management service and attach to the workspace, doesn't encrypt them.

The type that does get both layers is Sealed Safety Data: Anthropic encrypts it under the customer-managed key, and your storage service encrypts it again under the bucket's key.